Someone who wants to ask Claude about US public health surveillance data can find a plugin for that purpose in the Claude marketplace. The data it supplies is described as harmonized and comes from the Yale School of Public Health, with coverage at the level of states and counties. This plugin is called PopHIVE, and its marketplace page is claude.com/marketplace/plugins/pophive.